# In the file or on the device: where Claude for Excel keeps state

Some of what the Claude for M365 add-in writes belongs to a workbook, and some belongs to local storage, the browser storage of the webview in which Office runs the add-in. Two features show the split.

Session logging in Claude for Excel records summaries of conversations in the workbook. It is off by default, and a user enables it from the add-in's settings or simply asks Claude to. The setting sits in local storage, so once it is on it covers every workbook opened with that browser profile. Its output goes into the file: Claude maintains a sheet called `Claude Log` as the first tab, with one row per exchange giving the date, a summary of the user's request, what Claude did, and the result. That sheet is normal workbook content. Recipients of a shared copy receive it, and turning logging off does not remove it. Someone has to delete it.

Automatic opening of the task pane divides along the same line, with two switches under **Auto-open Claude**. **In files where you've opened Claude** is a personal default held in local storage. It stays behind when the user moves to another device or browser, and it can differ between Office apps on the same machine, because macOS gives each app its own storage and Windows can separate two apps.

**In this file** reflects a value stored in the document, `Office.AutoShowTaskpaneWithDocument`. It governs everyone who opens the file with an add-in of the same add-in ID, and each other ID has an independent value. The add-in writes the value and displays the switch in all installs, including those where Office cannot open the pane automatically. A read-only file is the exception: the switch is hidden and the value is left as it is.